**Our HTTP client auto-retries every failure with backoff. Is that safe for reading giant local session transcripts newest-first from the Compliance API?**

Not for every failure. On a very large session, `GET /v1/compliance/apps/sessions/local/{session_id}/messages` (a Claude Enterprise endpoint for sessions run on users' machines) can return a 400 saying the page is too large to read. Do not retry that request. If it used `order=desc`, start over and read the session oldest first from its first page, sending neither `order` nor `page`, and set your client's request timeout to at least 5 minutes.

```bash
curl --fail-with-body -sS \
  "https://api.anthropic.com/v1/compliance/apps/sessions/local/clls_01HxKpLmNoPqRsTuVwXyZaBc/messages" \
  -H "x-api-key: $ANTHROPIC_COMPLIANCE_ACCESS_KEY" \
  -H "anthropic-version: 2026-10-21"
```

Should an oldest-first page fail the same way, the "Transcript page too large" error guidance gives the next step.